**Q: We're upgrading a PHP app's Anthropic SDK from a 0.x release to 1.0. Its environment has `ANTHROPIC_PROFILE=legacy`, and no such profile exists on the host. Will that matter?**

Yes. `ANTHROPIC_PROFILE` names the saved profile, such as one created by `ant auth login`, that the SDK should authenticate with. The PHP SDK before 1.0 skips a named profile that doesn't exist, which is why the stale value has gone unnoticed. The TypeScript SDK before 1.0 skips it too.

Current Anthropic SDKs treat a nonexistent profile in `ANTHROPIC_PROFILE` as an error and don't fall through to another credential. Before upgrading, either remove the variable or point it at a profile that exists. `ant profile list` shows the profiles saved by the `ant` CLI.